An events-catering company inherits a half-built connection between claude.ai and its booking server from a departed engineer. The new maintainer intends to supply certificates from the company's side and finds, in the handover notes, that an Owner once issued a credential for automatic certificate setup.

That credential is the setup token of the Claude Enterprise MCP tunnel. The stack's setup component uses it to add a certificate authority (CA) to the tunnel through the tunnel certificate API, which is in beta.

It has to be dealt with before any certificate work. When a tunnel already has a setup token and you use your own certificates, revoke the token first and check the tunnel's CAs. The rule covers both "Your own CA" and "Your own server certificate". After that, the maintainer returns to the certificate steps and skips the revocation step when it comes up later.